# Worked example: predicting search counts across a multi-request turn

Take a Claude Messages API turn on `claude-opus-5-6` that spans two requests, with `max_uses` set to 4 on the web search tool. The first request makes three searches. How many can the second make?

**Case 1: direct calls.**

```json
{"type": "web_search_20250305", "name": "web_search", "max_uses": 4}
```

The `allowed_callers` field, which every version accepts, decides whether searches are direct or come from code execution. Here it defaults to `["direct"]`. The second request ends with a message made up only of `tool_result` blocks, so it continues the turn, as resuming after `pause_turn` would. The three earlier searches count, leaving one.

**Case 2: dynamic filtering.**

```json
{"type": "web_search_20260318", "name": "web_search", "max_uses": 4}
```

From `web_search_20260209` onward, the default caller is `["code_execution_20260120"]`, and code filters the results before they enter the context window. Searches run this way in an earlier request are not counted against the limit, so the second request can make four.

**Case 3: a resumption token.** With Resumable Messages, which is in beta, a turn resumed by token gets the limit per request. The second request may make four searches, for a total of seven in a turn whose `max_uses` is 4.

**A setting that does not change tokens.** In case 2 you might add `"response_inclusion": "excluded"` to drop search blocks that a completed code execution call in the same response consumed. Token usage stays the same, since Claude works from the code's output and not from those blocks.